**Questions and answers: scope, controls and uploads in the Egnyte MCP server**

*What is the Egnyte MCP server?*
It is the server behind the Egnyte listing in the Claude marketplace. MCP is the Model Context Protocol, and an MCP server gives AI agents a set of named tools to call.

*What can an agent do with it, and where?*
The marketplace listing says that AI agents can use the server to securely search, retrieve, and analyze content. It gives the scope as content stored in any Egnyte domain.

*How does it connect to Egnyte?*
By the listing's description, the server wraps Egnyte's public APIs.

*Which controls does it apply?*
The listing states that the server "enforces native permissions, compliance rules, and audit logging."

*Does it have tools for adding content as well as reading it?*
Yes. The listing's description names searching, retrieving and analyzing, and its tool list also includes tools for uploading and organizing content. Uploads are covered by `upload_file` and `get_upload_url`, and folders by `create_folder`.

*Are there tools for metadata and projects?*
Two tools concern metadata: `set_file_metadata` and `list_metadata_namespaces`. One concerns projects: `list_projects`. Together with the two upload tools and the folder tool, they make six tools for uploading and organizing:

```
upload_file
get_upload_url
create_folder
set_file_metadata
list_metadata_namespaces
list_projects
```